Why does a one-turn reminder stop reaching Claude in the middle of a tool loop when the person has not typed anything? Tool results travel in `role: "user"` messages, and the Claude Messages API counts such a message as the next user message even when `tool_result` blocks are all it holds. Each round of results thus stops the reminders placed before it from rendering, meaning their text is no longer delivered. This is how a system message with `clear_at: "next_user_message"` behaves. It is the turn-scoped system message, a beta that needs the `mid-conversation-system-clear-at-2026-08-21` header.